SEP-2577 (created 2026-04-14) assessed the deprecation of Roots, Sampling and Logging in the Model Context Protocol (MCP) as a net positive for security, with no new security concerns introduced. Of the three, Logging (`logging/setLevel`, `notifications/message`) was described as having minimal security implications. The proposal still saw a benefit in removing Logging, because doing so simplifies the protocol surface area.